**`thinking_mismatch_allowed` in production traffic**

`thinking_mismatch_allowed` entries are one of two signs in existing production responses of how the Claude API's preserved-thinking check treats an application. The check matches replayed `thinking` blocks to the conversation that produced them, on models such as Claude Sonnet 5.5. A request sent with only the `thinking-binding-controls-2026-08-01` beta header that got no error lists one such entry for each block that failed. The other sign is 400s from the check on some requests. The Message Batches API returns 200 in either case.